Every check is green on a QA tester's dashboard, yet the AI-written feature she just tried doesn't do what the product team asked for. She wonders whether her team is unusual. Findings from CodeRabbit, an AI code review platform, suggest the pattern is common. When the CodeRabbit team studied AI-generated pull requests across its customer base, the most frequent failure mode it found was code that compiled and passed tests yet still didn't solve the problem it was built to solve. Anthropic reported this in its May 27, 2026 article on CodeRabbit's agent orchestration system. CodeRabbit's response was to add a structured planning phase, built with Claude, that runs before any code is generated.